A city transit app's developer lists which Claude Tag Bundles (packages of instructions, repositories, plugins, credentials, and domains) will stay in place once manual edits are locked. She marks all of them as fixed.

Two entries need correcting. Claude Tag read-only mode leaves the on-call Bundle and a channel's own Bundle out of its attachment lock. People can attach, detach, and delete those two kinds wherever they're attached. What the mode does refuse is a change of status: nobody, organization owners included, can manually turn a Bundle into the on-call Bundle or turn it back into a normal one. Her list should show the on-call Bundle as movable and deletable, with only its on-call status protected. The mode is part of the Claude Tag API, in beta and available to Claude Enterprise organizations only.